Rafael runs a fiction-editing service and has opted in to server-side fallback, which retries a request on substitute models when the requested model declines for policy reasons. Reading the usage breakdown of one such turn, he wants to find the step that produced the reply he received.

In the Claude beta Messages API, `BetaFallbackMessageIterationUsage` reports token usage for the fallback-model attempt of a server-side fallback request. It is the terminal entry of a fallback-served turn. When a fallback hop's output is the returned message, the entry in `usage.iterations` for the iteration that completed it carries this type in place of `message`.

The other steps look ordinary. A hop that declined produces a `message` entry, and so do the serving hop's earlier tool-loop iterations. Rafael therefore cannot assume that every `message` entry belongs to the model he originally requested.